A marketing consultant built up notes and routines for Claude while using older models, adding a fix each time one of them slipped. He has now selected Claude Fable 5 in Claude Cowork and wonders whether those old fixes help or hurt. Anthropic's July 16, 2026 article warns that saved instructions written for an earlier model, such as skills (procedures taught to Claude) and memory files, often carry corrections that model needed. Carried forward, old corrections can constrain a new model.

Anthropic suggests revisiting that setup by asking Claude Fable 5 to do an audit. The prompt it offers is: "Go through my skills and saved memory. Which still fit, and which were written for an older model?"